**`stop_reason == "max_tokens"` with no text and no tool call**

`max_tokens` as a Messages API `stop_reason` means the turn hit the output token cap. The Claude Cookbook's manual Python zoom-tool loop handles the case where such a turn has content but no text block and no tool call. Tool calls are dealt with earlier in the loop. It returns the partial turn and asks for a concise wrap-up, once only.

```python
if (
    response.stop_reason == "max_tokens"
    and not any(block.type == "text" for block in response.content)
    and response.content
    and not nudged
):
    nudged = True
    messages.append({"role": "assistant", "content": response.content})
    messages.append(
        {
            "role": "user",
            "content": "You ran out of output tokens. State your final answer concisely now.",
        }
    )
    continue
```